**Configuring the built-in toolset in Claude Managed Agents**

In Claude Managed Agents (beta, header `anthropic-beta: managed-agents-2026-04-01`), an agent is a saved configuration that sessions later refer to. The tools an agent may use are part of that configuration. They are declared when the agent is created, in a `tools` array that sits at the top level of the `POST https://api.anthropic.com/v1/agents` body, next to `name` and `model`.

The built-in agent toolset enters that array as a single object whose `type` is `agent_toolset_20260401`. One entry stands for a whole group of tools, among them `bash`, `web_fetch` and `web_search`. Because the entry covers several tools, it has two layers of settings:

- `default_config` is an object holding the defaults for the tools in the toolset.
- `configs` is an array in which each object picks out one tool by `name` and holds the settings for that tool.

The defaults object takes an `enabled` flag and a `permission_policy`, and the two can appear together. The JSON request body below shows both layers for an agent on `claude-opus-5-6`:

```json
{
  "name": "Restricted Agent",
  "model": "claude-opus-5-6",
  "tools": [
    {
      "type": "agent_toolset_20260401",
      "default_config": { "enabled": true, "permission_policy": { "type": "auto" } },
      "configs": [
        { "name": "bash", "enabled": false }
      ]
    }
  ]
}
```

Read from the outside in, the body says: this agent has the built-in toolset, the tools are on by default under the `auto` permission policy, and `bash` is the one named exception.